Code that a user has selected, a document added to a project, a project's instructions and saved preferences all reach Claude by a route other than a message. An organization's AI security server can't count on examining them, because content of this kind might go uninspected. For system prompts and tool definitions the rule is absolute: they are never part of what the server receives. Both are limits of Inference hooks, the Claude Enterprise feature for allowing or denying governed requests.